Designing a database table for group rosters, a backend developer at a game studio sketches columns for full name, job title and department. He has not yet checked what the roster call delivers for each person.

The Claude API's List Compliance Group Members endpoint, `GET /v1/compliance/groups/{group_id}/members`, puts the members in a `data` array, and each member object has four fields: `user_id`, `email`, `created_at` and `updated_at`. One member looks like this:

```json
{
  "created_at": "2025-03-12T18:22:41.123456Z",
  "email": "jane.doe@example.com",
  "updated_at": "2025-03-14T09:05:17.456789Z",
  "user_id": "user_01WxYzAbCdEfGhJkMnPqRsTu"
}
```

His table needs four columns to store a member in full. Name, title and department are not among the fields, so he drops those columns. The two timestamp columns must allow null, because `created_at` and `updated_at` can each be null.